**latex-to-pdf: when it is used**

`latex-to-pdf` is one of two components of the LaTeX to PDF plugin in the Claude marketplace. Its description begins "Use before writing or compiling LaTeX" and goes on to give examples. One group of examples concerns the output someone wants as a PDF: a resume, CV, cover letter, paper, thesis, report or Beamer slides. Another concerns material the person already has, namely a .tex file or an Overleaf project to compile.